**Q: I've started a Claude Managed Agents session through the API. What can I actually do with it afterwards, and is this stuff generally available yet?**

After creation, a Claude Managed Agents session supports five operations: retrieve one session, list sessions, update one, archive it, or delete it. None of this is generally available yet. Managed Agents is in beta, and the beta header is `managed-agents-2026-04-01`. The beta covers four platforms: the Claude API, Amazon Bedrock, Claude Platform on AWS, and Claude Models on Google Cloud (Anthropic managed).

In the Python SDK the calls live under the beta namespace. Given a `session` that you created earlier, this reads it back and prints its status:

```python
retrieved = client.beta.sessions.retrieve(session.id)
print(f"Status: {retrieved.status}")
```